When Zoom webhooks misbehave, the Zoom plugin for Claude has a quick first step and a topical guide. Five-minute preflight checks, intended to come ahead of any deep debugging, are collected in `RUNBOOK.md`. Problems with signature verification, retries or URL validation are covered in `troubleshooting/common-issues.md`. Both files are linked from the troubleshooting part of the plugin's `setup-zoom-webhooks` skill in Anthropic's anthropics/knowledge-work-plugins repository.